**Does the helper know which branch it is on?**

Sofia, a release engineer, pastes repository status into every task she delegates in Claude Code, assuming the helper can't know the state of her code.

Usually it already does. A subagent that isn't a fork receives a git status snapshot, which Claude Code reads from the repository when the subagent starts. For a subagent working in its own worktree of that repository, the snapshot shows the worktree's branch, status, and recent commits. Sofia can drop the pasting in those cases. The snapshot is missing outside a Git repository and whenever it is turned off, which the `includeGitInstructions` setting relates to. The built-in Explore and Plan agents skip it regardless. It also reflects the moment the subagent started, since that is when Claude Code reads it.